**Printing text live and keeping the message: synchronous Java streaming**

Suppose a Java program should display Claude API text as it streams and still end up with a `Message`. On the synchronous client of the Anthropic Java SDK, one pipeline does both jobs. The `contentBlockDelta()` and `delta().text()` calls extract the pieces of text for printing, and every event is recorded along the way by a `MessageAccumulator` attached through `Stream.peek()`. The `createParams` variable is a `MessageCreateParams`.

```java
AnthropicClient client = AnthropicOkHttpClient.fromEnv();
MessageAccumulator accumulator = MessageAccumulator.create();

try (StreamResponse<RawMessageStreamEvent> streamResponse =
         client.messages().createStreaming(createParams)) {
    streamResponse.stream()
        .peek(accumulator::accumulate)
        .flatMap(event -> event.contentBlockDelta().stream())
        .flatMap(deltaEvent -> deltaEvent.delta().text().stream())
        .forEach(textDelta -> System.out.print(textDelta.text()));
}

Message message = accumulator.message();
```